`CLAUDE_CONFIG_DIR` determines the scope of a developer's Claude apps gateway sign-in in Claude Code. Claude Code keeps one gateway sign-in for each `CLAUDE_CONFIG_DIR` directory. In an organization that runs more than one gateway, a developer who switches from one gateway to another has to sign in again.